`user.define_outcome` can be sent more than once to the same Claude Managed Agents (beta) session, but only in sequence. Each event defines an outcome, meaning an end result graded against a rubric, and a session supports one outcome at a time. The point at which to send the next one is after the terminal `span.outcome_evaluation_end` event of the previous outcome has arrived. The earlier outcome stays in the session's history when the new one begins.